When an Anthropic Terraform provider configuration reads through a beta type and you want it on the non-beta one, rewrite the type so that it no longer contains `beta_` and take out `betas`, the attribute whose values go into the `anthropic-beta` header. Those two changes are the steps that the provider's documentation gives for taking a data source out of beta.